A commodity manager sees a note that a resin vendor may be behind a run of cracked housings, but nobody has signed off on it, and the engineers still think a machine setting is the more likely cause. He asks whether he can start shopping for another vendor.

The `supplier-escape-to-alternate-source` skill in the Claude for Manufacturing plugin handles these as two cases. The supplier-caused flag is the record saying a vendor caused a defect. If it arrives unapproved, the chain blocks and Claude reports it as needing an owner, since naming a vendor is a commercially significant claim. If evidence points at the supplier but the leading root-cause candidate is something else, the flag's `is_leading_candidate` and `competing_candidates` fields record that. Sourcing then proceeds as an exploratory search and is labelled as one.